Advanced planning and agentic coding, a focus on safety and reliability, and workload compatibility are the reasons given for Citi's selection of Claude. The customer quote, published on Anthropic's Claude Code for Enterprise page, reads: "Citi chose to leverage Claude as part of its AI powered Developer Platform because of its advanced planning and agentic coding capabilities, focus on safety and reliability, and compatibility with our workloads."